**Inspecting an HTTP 403 from a federation issuer update**

When a Claude API request to change a federation issuer (an external OIDC identity provider that the organization trusts) comes back with status 403, the response body can carry a specific code at `error.details.error_code`. Error handling should allow for this case in addition to the general HTTP errors shared by all methods. For the beta Update Federation Issuer endpoint, the code that accompanies the 403 in that field is `sandbox_egress_restricted`.